An IT helpdesk bot written in Go contains a hand-made helper that rebuilds each of Claude's replies piece by piece so it can be stored in the conversation. The helper runs at the end of each round, after the ticket lookups are done.

In a manual tool-use loop with the Claude Go SDK, one call replaces that helper. A reply from `client.Messages.New` is a `Message`, while the history sent in later requests is a slice of `MessageParam`. The method `resp.ToParam()` converts the first type into the second.

The timing changes too. Append the assistant response to the history before processing any tool calls:

```go
// resp comes from client.Messages.New
messages = append(messages, resp.ToParam())

// then check resp.StopReason, run the tools, and append their results
```

With this order, Claude's turn sits in the history ahead of the user message that carries the tool results for it.